After a cleanup, a restaurant-ordering agent starts failing. Someone trimmed the tool list sent to Claude, while the lookup step still points at a function that was dropped. The Claude API answers with HTTP 400 and an `invalid_request_error` with a message such as:

```
Tool reference 'unknown_tool' not found in available tools
```

In tool search, where Claude discovers deferred tools on demand, a `tool_reference` block names a discovered tool, and the API expands it from the matching definition in the `tools` array. This error means a reference points to a tool that isn't in that array. The API doesn't process the request.

The fix is a complete definition in `tools` for every tool that could be discovered, with `name`, `description`, `input_schema` and `defer_loading: true`:

```json
{
  "name": "my_tool",
  "description": "Full description here",
  "input_schema": { "type": "object" },
  "defer_loading": true
}
```